Before committing his Google Cloud KMS key to a workspace, the builder of a stargazing itinerary app drafts a homemade test: send a few requests to Claude and hope that nothing breaks. The Claude Console has a direct check that makes this unnecessary.

For customer-managed encryption keys (CMEK) on Claude Platform, each added key appears in the **Encryption keys** list on the Data retention page. He clicks **Verify** beside his key and reads one of two results. **Connected** means the check passed. **Connection failed** means it didn't, and he should troubleshoot the key. One known cause is a missing organization label: verification fails unless the key has `anthropic-org-<ORGANIZATION_UUID>` set to `true`, using the lowercase Anthropic organization ID.

Verifying comes after adding the key and before attaching it to a workspace, the step that can't be undone.